Destroying a resource in Claude Tag's Terraform support (beta API, Claude Enterprise organizations only) has a different result for each resource type:

- `anthropic_beta_claude_tag_slack_channel`: the channel is removed from Claude Tag together with its sessions and memory, and there's no undo.
- `anthropic_beta_claude_tag_slack_workspace`: Terraform stops managing the Slack workspace, whose settings remain as stored.
- `anthropic_beta_claude_tag_bundle_target`: the Bundle is detached from the channel or workspace it was attached to.